A session's `initial_events` array in Claude Managed Agents has a size limit and a type limit. It holds at most 50 events, and each must be either a `user.message` or a `user.define_outcome`. A `system.message` is refused, even though the `initial_events` of a scheduled deployment does accept that type. Since validation covers the list as a whole, one `system.message` among valid events stops the session from being created.